Every Monday, a recruiter opens a fresh session in Claude Cowork and types out the same background: what her team calls each hiring stage, which steps come in what order, and what the finished summary should look like. She has also been linking her apps one by one.

A plugin is meant to remove both chores. In Claude Cowork, a plugin is a pre-built toolkit for a role or workflow. Instead of wiring up connectors (integrations with other apps) one at a time and re-explaining how the team works every session, she installs the plugin. Claude then knows three things about the workflow: its vocabulary, its steps, and the outputs it expects. Those match what she has been retyping each week, namely the stage names, the order of the work, and the shape of the summary.